Claude Platform on AWS stands apart from both Amazon Bedrock listings by covering Claude Opus 5, Claude Sonnet 5.5 and Claude Haiku 5.5 for per-message effort, the Messages API beta that sets a new effort level for later turns. Neither Amazon Bedrock nor Amazon Bedrock (`bedrock-runtime`) lists those three. The complete set of eight is Claude Fable 5.2, Fable 5.1, Opus 5.6, Opus 5.5, Opus 5, Sonnet 5.6, Sonnet 5.5 and Haiku 5.5.